**Q: Is it true you can find out for free who a foundation has already given money to?**

Yes. The `opportunity_sources.md` reference in the grant-rfp-writer skill, part of Anthropic's Small Business plugin, notes that foundation 990s are public. These filings show exactly whom a foundation funded, for how much, and for what. The reference calls this "the highest-signal free research available in the nonprofit space." It raises the point under foundation directories, where it names Candid and equivalents as places to look for foundations. A nonprofit weighing an application can use the 990 to see a foundation's actual recipients, amounts and purposes before investing time.